# Review comments on a self-hosted Agent Proxy configuration

The change under review points Claude Code runners, which run the sessions, at a self-hosted Agent Proxy. The author summarized it as follows:

```text
Agent Proxy URL:   http://ops:pass@proxy.example.com
Runner flag:       --proxy-authorization-file
Google key prefix: /storage/v1/b/<bucket>
Proxy start log:   agent_proxy_hook_missing
Test host saw:     secret:<id>
```

**URL.** A runner will exit at start with this value. The URL that the `spawn-runner` hook or the runner's image passes must start with `https://` and omit any user name or password.

**Flag.** Please remove `--proxy-authorization-file`. Neither it nor `--proxy-authorization-command` can be combined with an Agent Proxy URL. Confirm the runner requirements as well.

**Prefix.** The path prefix of a Google Cloud service account key must name the bucket or project and end in `/`, so this should be `/storage/v1/b/<bucket>/`. Sessions that upload need a separate prefix, `/upload/storage/v1/b/<bucket>/`. If the key is later used for BigQuery, don't treat a prefix as a data boundary, because it doesn't limit the data that a BigQuery job reaches.

**Start log.** `agent_proxy_hook_missing` says that the proxy found no `request` file in the hooks folder, or found no folder. The proxy is therefore running without a request hook. Install the hook, read it, and then restart the proxy.

**Test host.** The host received the secret reference itself, which is the pointer to an entry in the proxy's secrets file. Re-enter the credential with the **Use secret references from your self-hosted agent proxy** checkbox selected.